**Who presses the button in a theatre lighting assistant?**

A stage technician's Go tool lets a Claude Managed Agents session load lighting cues through a custom tool. The team has just added the SDK's session tool runner (`client.Beta.Sessions.Events.NewToolRunner`), yet their older event loop still contains code that loads cues, and nobody is sure which side should do it.

Execution belongs to the runner, so that code comes out. The loop keeps three duties. It sends the `user.message` that carries the technician's request, it shows the agent's messages, and it retains the `ask` branch for calls that are paused pending a decision:

```go
if current.EvaluatedPermission == anthropic.BetaManagedAgentsAgentEvaluatedPermissionAsk {
    // decide allow or deny, then send OfUserToolConfirmation
    // with ToolUseID: current.ID and the Result
}
```

The branch stays because the runner sends no confirmations. Use the latest SDK, as an older runner can run a denied call.